An upgrade of `@zoom/rivet` calls for checking again that OAuth install and callback still work and that tokens persist, and for confirming each module's port and its `/zoom/events` mapping. Both revalidations are the last two entries of the safe upgrade checklist for Rivet. That checklist appears in the versioning and compatibility reference of the rivet-sdk skill, within the partner-built Zoom plugin for Claude on GitHub at anthropics/knowledge-work-plugins.